Putting an image of a signature, or of initials, onto a PDF is one of the tasks covered by PDF Viewer, a plugin on the Claude marketplace that works through a live interactive viewer. The listing words the task as "Place a signature or initials image on a PDF". The slash command that carries it out is `/sign`.